**`claude mcp list` timed out with the sleep/clock message. I reran it and now get "Skipping connection (recent failure cached". Stuck?**

No. Wait 15 minutes, then run the same command again.

From the shell, the recovery for Claude Code's `MCP server "<name>" connection timed out. Your computer went to sleep or its clock changed while connecting.` is to repeat whichever command you ran: `claude -p`, `claude mcp list`, or `claude mcp get`. Keep the computer awake until the connection attempt finishes. The 15-minute wait applies only when that rerun fails with a message starting `Skipping connection (recent failure cached`. Once the server connects, you have nothing further to fix.